A reviewer looks at Fatima's SQL-style plugin for Claude Code, sees a perfect test score and asks, "Wouldn't Claude have done that anyway?" She has been answering by uninstalling the plugin and retrying prompts by hand.

`claude plugin eval`, in Claude Code v2.1.269 or later, builds that comparison in as the no-plugin baseline. A case's runs are repeated without the plugin, which yields two scores: `WITH`, from the set of runs called the with-arm, and `W/OUT`, from the without-arm. Their difference, `Δ`, is what the plugin contributed. For example, `WITH` 1.00 and `W/OUT` 0.33 give a `Δ` of +0.67.

If a case scores 1.0 both with and without the plugin, the plugin isn't what made it pass, and the reviewer's doubt is justified for that case. Some cases run the with-arm only.